A civil-engineering firm on Claude Enterprise loads per-employee Claude costs into its data warehouse each week. The pipeline's new owner hears that some reporting calls have been superseded and needs to know whether hers are affected and which instructions apply.

On October 29, 2026, four endpoints of the Claude Enterprise Analytics API were designated legacy: `usage_report`, `cost_report`, `user_usage_report` and `user_cost_report`. All four remained supported, so a pipeline reading `user_cost_report` did not have to be rewritten that day.

Two migration guides were provided, and they serve different integrations. Hers is "Migrate from the Claude Enterprise usage and cost reports". The other, "Migrate from the Usage and Cost API", is for code built on that separate API, which also became legacy. The newer option, launched the same day, was the beta Usage and Cost Analytics API, called with the `analytics-usage-cost-2026-08-24` beta header.